`gates.py` is a module of the `merchant_agent` package in the GitHub repository anthropics/commerce-agents, part of the code shared by all three paths of the Claude-based merchant agent. It holds four things: provenance for listings and campaigns; the options hold, which means a family listing (one with options and variants) is priced and restocked per variant; the apply and discard gates; and the text of the staging reminder.